Log files at Dana's hosting company run very long. Her troubleshooting assistant, built on the Claude Messages API, opens them whole, and she would like a ceiling on how much text one look at a file shows.

The text editor tool version `text_editor_20250728` has an optional field for this, `max_characters`. It sets the maximum number of characters displayed when viewing a file. The value is a number or null, with a minimum of 1. When it isn't specified, the full file is displayed, which explains what Dana sees. She adds the field to the entry in her `tools` array:

```json
{
  "type": "text_editor_20250728",
  "name": "str_replace_based_edit_tool",
  "max_characters": 10000
}
```

The version matters here. The earlier `text_editor_20250124` and `text_editor_20250429` tools don't list `max_characters` among their fields, so Dana declares the `20250728` version.